A fleet administrator has pushed a required launcher to four hundred developer laptops through Claude Code managed settings. He has no remote shell on those machines, so he can't stop anything on them, and he wonders whether old background processes will linger.

Claude Code handles most of this without him. After a settings push that sets `CLAUDE_CODE_PROCESS_WRAPPER` (v2.1.208 or later) or `processWrapper` (v2.1.210 or later), the first session someone starts on a machine automatically retires any leftover on-demand background service that is still unwrapped. The gap is machines where nobody opens a new session: a laptop whose owner is on leave keeps its unwrapped background service until a session starts there. He should treat idle machines as not yet converted, and Windows machines as unwrapped regardless, because Claude Code ignores the variable on Windows.